Missing or invalid parameters in a standard authorization request have a specific result in signing in with Claude, a Beta Service: an error page is shown, and no redirect returns the person to your app. The fault lies in the request that the app built, so the remedy is to correct that request in your code.